`tinyphone-cannot-do` is a skill in the Tinyphone plugin for Claude, a plugin that keeps only chosen apps on a kid's or a parent's iPhone. The skill sets out what Tinyphone cannot do, "so an assistant says so instead of pretending," as the marketplace listing puts it. Its uses include cases where a person asks Tinyphone to set up a phone from the chat, or to read messages, photos or where someone is.